A person who always uses a screen reader can have Claude Code start in screen reader mode in every session on their machine, whichever terminal they open, the VS Code integrated terminal among them. This machine-wide choice is made once in the user settings file, not in a project's settings, by adding the `axScreenReader` key with the value `true`:

```json
{
  "axScreenReader": true
}
```